Recording data is not enough for students in a grades 6–8 science lesson; they are expected to analyze and interpret it, using graphs, rates, proportions or computational models where these fit. The teacher states which science and engineering practice (SEP) is assigned. At least three named look-fors describe specific behaviors and teacher moves, covering the SEP and also the crosscutting concept (CCC) in the foreground. Anthropic's `k12-lesson-plan-creation` skill sets these expectations for the quantitative Investigation phase in its science reference.